**Q: Is a plugin's `name` safe to use as a permanent key in our inventory database? (Claude Enterprise, Plugins API)**

Use `id` instead. A Plugin's `name` is a lowercase identifier that is unique within its plugin marketplace, the one identified by `marketplace_id`. The uniqueness guarantee covers that one marketplace, so `name` alone is a weak key across several.

Whether `name` can change depends on the owner. For an organization-owned Plugin, it is fixed for the Plugin's lifetime. For a member-owned Plugin, it changes when the owner renames the Plugin in claude.ai, while the `id` (for example `plugin_01JyHfbRkZvD1gW7oTqXc3Ne`) stays the same. An inventory keyed on `name` would lose track of a member's Plugin after a rename, and one keyed on `id` would not.